Students using a statistics tutoring site want to see what Claude was trying to run before an answer appeared. The Go developer behind it considered asking Claude to repeat each command in prose. The Claude API response already contains that record. Server tools, such as code execution and web search, are executed on the server side, and the call Claude made shows up in the Anthropic Go SDK as an `anthropic.ServerToolUseBlock`. Its `b.Name` field gives the server tool's name, and `b.JSON.Input.Raw()` gives the input as a raw JSON string.

```go
for _, block := range response.Content {
    switch b := block.AsAny().(type) {
    case anthropic.ServerToolUseBlock:
        fmt.Println("tool:", b.Name, "input:", b.JSON.Input.Raw())
    }
}
```

The tutoring site can print those two values in a "show the work" panel, one entry for each such block in `response.Content`.